**Q: After about a minute, my `app.sendMessage` promise rejects. Should my MCP App show "Message not sent" so the user knows?**

Don't show that, because it can be false. The promise rejects when the MCP Apps SDK stops waiting, which happens after 60 seconds by default, and Claude can still have the message after that time. The timeout tells you only that the SDK gave up waiting. In your `catch` block, use wording that states the uncertainty, such as "The request couldn't be confirmed." A malformed request can also reject the promise, so a rejection isn't always a timeout. Leave the control that sends the message usable so the user can try again, and don't retry in code.